A gitignored file can show up when Claude Code searches by file name yet be missed when it searches by content. The two tools treat `.gitignore` differently. Grep, the content search, leaves ignored files out unless Claude hands it the file's path directly. Glob, the name search, includes ignored files by default. For Glob results that exclude what `.gitignore` lists, set `CLAUDE_CODE_GLOB_NO_IGNORE=false` before you start Claude Code.